**Q: Setting up mocks for tests against Claude Managed Agents. Which method and path pairs do I need to stub for the agent resource?**

Five pairs cover agents, the persisted, versioned objects that hold a model, system prompt, tools, MCP servers and skills:

| Operation | Method | Path |
|---|---|---|
| Create | `POST` | `/v1/agents` |
| List | `GET` | `/v1/agents` |
| Get | `GET` | `/v1/agents/{id}` |
| Update | `POST` | `/v1/agents/{id}` |
| Archive | `POST` | `/v1/agents/{id}/archive` |

All three writes use `POST`, update included, so your mock has to tell list from create and get from update by method, since each pair shares a path. Don't stub a delete route, because agents have none. To mirror the real behavior, treat archive as permanent: the agent turns read-only, new sessions can't reference it, and no call reverses it.